# Build sequence: standing up a second organization for EFS

A second organization is needed when a company wants to offer Enterprise Frontier Safeguards (EFS) and its customers' traffic includes protected health information (PHI), which has to stay out of EFS. The work proceeds in four stages.

**Stage 1: divide the traffic.** PHI traffic remains in the current organization, which gets no EFS. Traffic without PHI belongs in the second organization, set to **Customer use** and kept separate from the company's internal organization.

**Stage 2: obtain the organization.** Create or link it in the Verification Portal when the portal offers an organization for customer use. If it doesn't, ask the Anthropic account team. Accept the terms before setting up EFS.

**Stage 3: set up EFS there.** A workspace created with EFS on has Access Transparency on before it handles a single request. Access Transparency records, through the Compliance API, access to the company's data by Anthropic personnel, for everything the feature covers. Recording can nonetheless begin as late as 2 hours after it turns on, and access in that period might leave no record. These workspace-level rules hold on Claude Platform, Claude Platform on AWS, and Claude Models on Google Cloud (Anthropic managed), and they take precedence over the general Access Transparency rules and the EFS guide's Access Transparency check where the two disagree.

**Stage 4: onboard customers there.** Onboarding means the user profile and eligibility list calls, made in the second organization. A credential for any of its workspaces will do:

| Where the calls run | Credential |
| --- | --- |
| An engineer's own machine | CLI sign-in |
| A workload | Workload Identity Federation token with the `workspace:developer` scope |